A webhook handler for a multiagent setup in Claude Managed Agents may need to know which thread caused a given notification. Thread-related webhook events, the ones named `session.thread_*`, carry that information themselves. Since June 9, 2026 they include the identifier of the triggering multiagent thread in a field called `session_thread_id`.